To find out which OpenTelemetry destinations an organization has registered with the Claude API, or which of them cover particular workspaces, a caller uses "List Telemetry Destinations", a beta endpoint. Limiting the results to given workspaces is optional. The newest destination appears first in the results. The request is a GET on the collection path:

```
GET /v1/organizations/telemetry_destinations
```